**Case study: a log-triage agent built on Claude Managed Agents**

A platform team wanted an agent that reads build logs and queries an internal ticket system exposed as an MCP server. Four requirements came up, and releases from May 2026 answered each.

**The logs were very large.** As of May 19, 2026, Claude Managed Agents handled oversized tool results automatically. When output from `agent_toolset` or an MCP tool exceeded 100k characters, about 25k tokens, it was spilled to a file in the sandbox. The model got a truncated preview and the path, and could open the file for the complete text.

**The ticket server sat on a private network.** MCP tunnels, available from May 19, 2026, connected to MCP servers in that position. The team noted its research preview status in the plan.

**Tools changed during long investigations.** That day's release also allowed the agent's MCP server and tool configurations to be updated for a session already active.

**The team preferred to run tool execution itself.** Self-hosted sandboxes offered an alternative to running it in Anthropic's infrastructure. They too became available on May 19, 2026.

One more date affected the schedule. The team used Claude Platform on AWS, where self-hosted sandboxes arrived ten days later, on May 29, 2026. Webhooks and multiagent orchestration for Claude Managed Agents landed there in the same release. It also introduced new IAM actions and a managed policy, `AnthropicSelfHostedEnvironmentAccess`, which the team passed to its AWS administrator for review.